**Messages between Claude Desktop sessions**

A message that Claude sends to another session in the Claude Desktop Code tab shows up there as a card, labeled with the sending session's title and carrying a link back. If the receiver is mid-task, Claude Code holds the message, and Claude reads it once the current work finishes. The receiving Claude can reply. Delivery to an archived session isn't possible, and Claude tells you when a message doesn't go through.